**After a Not approved result on a Linked billing app**

A **Not approved** result takes resubmission out of the developer's hands: the Linked billing app can't be published again from the developer's side, and editing it starts no new review. Another review has to be requested from Anthropic support. Where the rejected item was a change to a live app, that change remains in effect, and only the app's test users can make new connections. These rules belong to the Claude Platform OAuth beta.